**Questions and Answers About Coefficient SuperAgent**

*What is it, and what does it answer?*
Coefficient SuperAgent is listed in the Claude marketplace, where it is described as "the data agent built for everyone." It takes questions about a company's business data, with pipeline, revenue and customers given as examples, and draws its answers from systems the company already runs.

*Can it connect to any system a user likes?*
No. Connections are limited to systems approved by the company's admin. Snowflake, Databricks, Tableau, Salesforce, HubSpot, NetSuite and QuickBooks are the examples named in the listing.

*What does Coefficient claim about access and records?*
Three claims appear in the listing. SuperAgent enforces source-level access for every user, it keeps an audit log of every question and answer, and it is SOC 2 Type II.

*Which tools deal with Playbooks and tasks?*
Playbooks, which teams run for repeated work, have three tools: `coeff_list_playbooks`, `coeff_get_playbook` and `coeff_run_playbook`. Tasks have a parallel set: `coeff_list_tasks`, `coeff_get_task` and `coeff_run_task`.

*Are there tools named for sending and for conversations?*
Yes. SuperAgent also provides `coeff_find_send_targets` and `coeff_send`, along with `coeff_list_conversations`, `coeff_poll` and `coeff_respond`.

*How can someone check an answer?*
Each answer comes with the source data SuperAgent queried and the filters and calculations it used, and the underlying rows can be opened in a table that supports sorting and searching.